An `EmbeddedResource` in the Model Context Protocol (MCP) schema version 2026-07-28 puts a resource's contents into a prompt or tool call result. For a text file, the inner `resource` object holds `uri`, `mimeType` and `text`. The `annotations` object sits at the top level of the block, as a sibling of `resource`, not inside it.

```json
{
  "type": "resource",
  "resource": {
    "uri": "file:///project/src/main.rs",
    "mimeType": "text/x-rust",
    "text": "fn main() {\n    println!(\"Hello world!\");\n}"
  },
  "annotations": {
    "audience": ["user", "assistant"],
    "priority": 0.7,
    "lastModified": "2025-05-03T14:30:00Z"
  }
}
```